A graduate student in pharmacology has written "look at whether the drug works" as her trial's goal. Her advisor asks for wording that a protocol reviewer would recognize.

The clinical-trial-protocol skill's FDA clinical protocol template, in anthropics/healthcare, defines an objective as the purpose for performing the study in terms of the scientific question to be answered. Each one is expressed as a statement of purpose, with verbs such as to assess, to determine, to compare or to evaluate.

The statement includes the general purpose, such as efficacy, effectiveness or safety, and/or the specific purpose. Examples of a specific purpose are dose-response, superiority to placebo, or the effect of an intervention on disease incidence, disease severity or health behavior. She could rewrite her goal as "to evaluate the efficacy of the drug and determine its superiority to placebo," which names both.